Nobody is sitting at the server that grades practice essays for Halima's exam-prep site, so nobody can click through a browser sign-in. Her workaround has been to connect remotely, run `ant auth login --no-browser`, and paste the returned code into the terminal by hand.

That flow still needs a person. Interactive sign-in with the `ant` CLI is intended for local development and scripting on a developer's own machine. For non-interactive workloads such as CI, servers and containers, Claude Platform provides Workload Identity Federation (WIF). The CLI's profile configuration file has a federation block, and federation is one of the credential sources that this command can report:

```bash
ant auth status
```

Halima can read the `(active)` rows to confirm which source the server selected. The command reports status and is not a health check, so scripts should not depend on its exit status.